A partner at a private equity firm is selling one of its portfolio companies at an ambitious price. The draft list of selling points she has received mentions the company's awards and its office culture, and she doubts that these will persuade a buyer to pay that figure.

The cim-builder skill from Anthropic's Investment Banking plugin (anthropics/financial-services repository) gives her two tests for a Confidential Information Memorandum (CIM). First, the investment highlights, the 5-7 key selling points in the Executive Summary, should address what the skill calls the 3 things every buyer cares about: growth potential, margin profile and defensibility. Second, the skill says that the CIM sets expectations on valuation, so the narrative should support the asking price.

She can check that the highlights together cover growth, margins and defensibility, and then read the story to see whether it backs her price.